**Q: My Python Agent SDK code stops at the first `ResultMessage`, since a query only ever produces one. But with a dynamic workflow I never see the final output. What's wrong?**

A: The one-result assumption doesn't hold here. A dynamic workflow is a script Claude launches through the Workflow tool and the Claude Code runtime runs in the background. Launching it is one turn and its completion is another, so the `query()` stream yields a `ResultMessage` for each turn. The last one carries the final result. Let the loop run to the end and overwrite your stored value each time:

```python
result = None
async for msg in query(prompt=prompt, options=options):
    if isinstance(msg, ResultMessage):
        result = msg.result
print(result)
```

Dynamic workflows work with SDK 0.2.90 and later, which bundle a compatible CLI.